**Worked example: tracking meeting state in a React component with Zoom Component View**

A React component embeds a Zoom meeting with Component View, the embeddable mode of the Zoom Meeting SDK for Web, and needs to know whether the user is in the meeting. The `zoom-meeting-sdk-web-component-view` skill, part of the partner-built Zoom plugin in anthropics/knowledge-work-plugins, uses the pattern below. `clientRef` is a React ref holding the client from `ZoomMtgEmbedded.createClient()`, and `setIsJoined` is a state setter.

```tsx
useEffect(() => {
  if (!clientRef.current) return;

  const handleConnectionChange = (payload: any) => {
    if (payload.state === 'Connected') {
      setIsJoined(true);
    } else if (payload.state === 'Closed') {
      setIsJoined(false);
    }
  };

  const handleUserAdded = (payload: any) => {
    console.log('Users joined:', payload);
  };

  clientRef.current.on('connection-change', handleConnectionChange);
  clientRef.current.on('user-added', handleUserAdded);

  return () => {
    clientRef.current?.off('connection-change', handleConnectionChange);
    clientRef.current?.off('user-added', handleUserAdded);
  };
}, []);
```

The effect has an empty dependency array and exits at once if the ref is null. Otherwise it registers two listeners. The `connection-change` handler marks the user as joined when `payload.state` is `'Connected'` and as no longer joined when it is `'Closed'`. The `user-added` handler logs the users who joined. In the cleanup function, `off()` receives the same handler functions that were given to `on()`, which unsubscribes them.

The `on()`/`off()` pair belongs to Component View. Client View, the SDK's full-page mode, uses callbacks and listens with `inMeetingServiceListener()`.

Because Component View's API is Promise-based, a failed join is handled separately from these listeners, by wrapping `await client.join()` in try/catch. The caught error carries its code in `error.reason` and a description in `error.message`.